A tabletop role-playing companion loads pages of world lore, house rules and character sheets into its system prompt. Players notice a lag even when they ask for the name of the tavern keeper, and the logs show Claude Sonnet 5 emitting thinking blocks on such trivial turns.

Adaptive thinking is on by default for Claude Sonnet 5, and large or complex system prompts can make it trigger more often than wanted. The triggering is steerable, so the developer can keep thinking available for tricky rules disputes and add guidance like this:

```text
Thinking adds latency and should only be used when it will meaningfully improve answer quality, typically for problems that require multistep reasoning. When in doubt, respond directly.
```

After adding it, the developer should measure the effect on performance, as with any prompting change.